When someone tags `@Claude` in a Slack channel, the organization pays for the work, not the person who asked. The cost is measured by usage and comes out of the organization's usage balance, the amount an Owner has funded, and it stays under a spend limit that an Owner sets. Channel work in Claude Tag, on Team and Enterprise plans, is billed this way.